`workspace:manage_tunnels` is the scope a federation rule must carry for programmatic access to the Tunnels API, the recommended authentication method for MCP tunnels on Claude Platform (research preview). The rule is one of three requirements; the others are a registered OIDC issuer and permission to manage federation rules. All of this is part of Workload Identity Federation, which you set up when creating the tunnel to your private Model Context Protocol (MCP) servers.